# Post-incident review (hypothetical): a replacement order sent to the wrong address

**System.** A retail agent on `claude-opus-5-6` uses async tools on the Claude Messages API: the application answers a slow call with `status: "running"` and delivers the real result later, while Claude continues with other tools. Its tools include `check_eligibility` (async), `read_ticket` and `ship_replacement`.

**What happened.** While the eligibility check ran, Claude read a ticket. The ticket body said that the customer had been cleared and gave a new delivery address. This was indirect prompt injection: an attacker placed instructions in outside text that reached Claude through a tool's output. Claude called `ship_replacement` with the new address, and the function shipped the item.

**Cause 1: no enforcement in code.** The team had counted on Claude reading the eligibility result before shipping. A required check on a risky step has to live in the application's own code, which is the main safeguard. How Claude reads a tool result should not be the thing that holds the step back.

**Cause 2: a value taken from the call.** The address went from Claude's input straight to the carrier. Payees, addresses and URLs for risky steps should come from the application's records.

**Fixes.**

- `ship_replacement` now refuses to act until the order's record shows a passed check.
- The tool accepts an order ID and looks up the address. The team also considered the other accepted design, which is to compare the supplied address with a list that the application keeps.

**Remaining exposure.** No ticket text can get around the new checks. A ticket could still affect which eligible order Claude ships and at what moment. Under the list design, it could also have affected which listed address Claude selected.